Twenty is the most iterations that can be requested for one outcome in Claude Managed Agents (beta), where an outcome is an end result that the agent revises until a rubric is met. Specifying nothing gives 3. A developer who wants more room than the default, say 5 rounds on a financial model, adds `"max_iterations": 5` to the `user.define_outcome` event, where that field is optional.